`.with_raw_response` in the Anthropic Python SDK v1 returns an `APIResponse` on the sync client and an `AsyncAPIResponse` on the async client. These are the classes that `.with_streaming_response` was already using. In 0.x the accessor handed back a single class, `LegacyAPIResponse`, regardless of whether the client was sync or async.

```python
# async client, v1: response is an AsyncAPIResponse
response = await client.messages.with_raw_response.create(...)
```